**Q: I just stopped SCIM pushes from our old identity provider as part of migrating our Claude and Console orgs. Can I carry on right away, and where do I go next?**

Wait approximately one hour after disabling the SCIM pushes. Then open the "Identity and access" page, find Global SSO Configuration, and set the provisioning mode to "Invite only".

The page lives at a different address for each product:

- Claude: claude.ai/admin-settings/organization
- Claude Console: platform.claude.com/settings/identity

Make the change on all connected Claude or Console organizations, not only one of them. "Invite only" stops SCIM, the automatic user sync from the identity provider, from managing users, while they remain in the organization. Deleting the SCIM directory comes after this step.